**Our team lives in Slack. Can we hand Claude tasks there without switching to another window?**

Yes, with Claude Tag, which brings Claude into your team's Slack workspace. You tag Claude in a channel or a thread, and it carries out the task in that same place. It has two things to work from: the conversation itself and the tools that your admin has connected. It is the same Claude that you would meet in the chat window, shaped for a different kind of work. If a task relies on a particular tool, check which ones your admin has connected.